**Q: What does the recommended Bitmap-to-BitmapSource helper for the Zoom Video SDK WPF sample look like, step by step?**

The Zoom plugin's UI Integration Guide for the Zoom Video SDK on Windows calls it `ConvertBitmapToBitmapSource`:

```csharp
[DllImport("gdi32.dll")]
private static extern bool DeleteObject(IntPtr hObject);

private BitmapSource ConvertBitmapToBitmapSource(Bitmap bitmap)
{
    if (bitmap == null) return null;

    IntPtr hBitmap = bitmap.GetHbitmap();
    try
    {
        var source = System.Windows.Interop.Imaging.CreateBitmapSourceFromHBitmap(
            hBitmap,
            IntPtr.Zero,
            Int32Rect.Empty,
            BitmapSizeOptions.FromEmptyOptions());
        source.Freeze();
        return source;
    }
    finally
    {
        DeleteObject(hBitmap);  // Prevent GDI handle leak
    }
}
```

A null bitmap returns null straight away. Otherwise the method gets a handle with `GetHbitmap()` and passes it to `CreateBitmapSourceFromHBitmap` along with `IntPtr.Zero`, `Int32Rect.Empty` and `BitmapSizeOptions.FromEmptyOptions()`. Before returning the result it calls `source.Freeze()`, which gives cross-thread safety in WPF. The `finally` block then deletes the handle.